**The `s3:prefix` condition for EFS readers**

An `s3:prefix` condition restricts `s3:ListBucket` to the prefixes that your team may read in a customer-owned S3 bucket for Enterprise Frontier Safeguards (EFS, in beta): `transcripts/`, `review-cases/`, `review-responses/`, `review-summaries/`, and `review-notices/`. Listing is one of three permissions for reading Transcripts and Safety Cases. The others are `s3:GetObject` under those prefixes and `kms:Decrypt` on the key. For a file's earlier versions, also allow `s3:GetObjectVersion` and `s3:ListBucketVersions` with the same limits.